A spinner labeled "Waiting for confirmation" has been turning for twenty minutes in a network-monitoring app built on Claude. The app opened an enrollment link in a new tab for a customer's admin, and its code is waiting for the browser to come back or for a message from Anthropic.

Neither will arrive. The enrollment link opens Anthropic's Verification Portal, where an end customer links their user profile (the record that separates their traffic from the platform's other traffic) to their own Anthropic organization. Once that is done, the portal doesn't send them back to the platform's product, and Anthropic doesn't tell the platform that the link was made.

The app should remove the spinner and put the instruction in its own interface, next to the button: "Finish in Anthropic's portal, then return to this page."